**An error from echoing the assistant's turn**

Stateless code builds each Claude Messages API call by adding Claude's last response and then the user's input. That habit produces an error once the server is holding the conversation, because the response is stored already and must not be sent twice. The fix is to begin with the `user` message, whether it holds a new question or `tool_result` blocks for the preceding `tool_use`. The request type with this constraint is the continue request of a message thread (beta), marked by `"type": "continue"` in the `thread` field.